An organization that secures its AI agents only by finding today's threats and mitigating them stays in a reactive position and is forever pursuing whichever exploit comes next. Firmer ground comes from building the agentic solution itself on Zero Trust principles. That argument belongs to Anthropic, which sets it out in "Zero Trust for AI Agents" before presenting implementation guidance for security architects and engineers.